**My loop has always exited on `end_turn`. With Claude's async tools, that drops my test results. What should it do instead?**

A response with no tool call doesn't mean the work is over. With async tools on the Messages API, a call that you answered with `"status": "running"` may still be going. Store the response, wait up to an idle limit for a call to finish, and send its result in a new `user` message. Stop if nothing arrives. In Python, with your own helpers for storing the response, collecting finished calls and adding results:

```python
if not calls:
    add_response(response.content)
    late_results = take_finished(MAX_IDLE_SECONDS)
    if not late_results:
        return
    add_results(late_results)
    continue
```

`calls` lists the response's `tool_use` blocks. Set `MAX_IDLE_SECONDS` longer than your slowest tool takes; 1800 is an example value.